Ceramicists ask a glaze-recipe advisor quick questions, and its developer picked fifty of those exchanges to confirm that her Claude API code never damages earlier reasoning. Not one loss showed up, and she is ready to close the ticket.

She should first count how many `thinking` blocks those requests actually sent back. Claude's preserved-thinking check examines replayed thinking blocks, and three situations give it nothing to examine. The first request of any conversation replays nothing. A short turn may return no thinking block. A harness that strips thinking before resending has removed the evidence itself.

Her sample of brief, mostly opening exchanges could easily fall into the first two groups. The replayed-thinking count has to be read before the drop count, on every run. If nothing was replayed, zero drops says nothing about her code, and she needs longer multi-turn conversations that keep their thinking.